**Troubleshooting: problems after an email domain change with Claude and Google Workspace SSO**

These entries apply to organizations that use Google Workspace single sign-on (SSO) for Claude without Google directory sync (SCIM), and that use a custom user attribute to keep sending Claude each person's existing address.

**A user signs in with SSO and sees an empty account.**
Claude picks the account from the address in the Claude SAML app's `email` attribute. If Google sent the new address, the user landed in a new account. Editing the address on the existing account is not an option, since Claude doesn't allow it to be changed. Google needs to send the address that is already on that account. To catch this early, change the primary email for only two or three test users at first, and have them confirm that their chats are present after an SSO sign-in.

**A user signed in some other way with the new address and has no chats.**
Check whether Require SSO is on for both domains. Without it, a non-SSO sign-in with the new address leads to a new, empty account. The setting should be turned on after the test users succeed and before everyone else's primary email changes.

**A user can't sign in.**
Look at their custom attribute in Google Workspace, because anyone left blank may be unable to sign in. It should hold the address on their Claude account, or their own address if they have no account yet. People assigned to the app after the change need it filled in too.

**A data export code never arrives.**
Claude still sends account emails to the old address. Confirm that the old address was kept as an alias.